The `display_name` of a Claude Tag Bundle credential is one of three required fields when the credential is added, alongside `allowed_hosts` (the hosts that get it) and `auth` (its secret and settings). The name is a string on one line, such as `Cloud Storage reports`. It can't be blank, and it can't contain `sk-ant-`. A bad name costs the whole request, because the API stores nothing if it refuses any field. These rules come from the Claude Tag API, in beta for Claude Enterprise organizations only.